Lena is launching a pottery studio's online presence on Hostinger. Her site is already published, but chores remain: she needs a second domain name, a DNS record changed, a mailbox for bookings, and a look at why the last build misbehaved. She wonders whether Claude can help with anything after the deployment itself.

With the Hostinger Connector plugin from the Claude marketplace, Claude Code can do more than deploy. Claude can search and register domains, edit DNS records and snapshots, and check build logs. It can also manage mailboxes, online stores, email marketing contacts, subscriptions and orders. Lena states each need in plain language and Claude picks the right tool. A DNS change, for instance, can be requested as "create an A record pointing example.com to 1.2.3.4".